A user of Farah's bulk-import tool pressed Stop, got an acknowledgment, and later saw the import marked as finished. Farah maintains the Model Context Protocol server behind it and wonders whether that is a bug. Under MCP Tasks, the extension for long-running operations, it is permitted behavior.

When a client sends `tasks/cancel`, the server acknowledges the request with an empty result and honors it when possible. Cancellation is cooperative, though: the acknowledgment recognizes the intent without obliging the server to stop the work. The task may still reach a terminal status other than `cancelled`, namely `completed` or `failed`. Farah's handler should return the empty result and halt the import where it can, and the client should use the task's final status from `tasks/get` to tell the user what actually happened.